**Choosing between `https://mcp.example.com/` and `https://mcp.example.com`**

Two spellings of one MCP server address can both be technically correct absolute URIs under RFC 3986, and interoperability improves when implementations settle on one. The recommended choice (SHOULD) is to drop the final slash every time, keeping it only where it carries meaning for that specific resource. This guidance comes from the Model Context Protocol authorization specification dated 2026-07-28 and applies to the canonical server URI that clients place in the `resource` parameter.